A cost analyst in Lisbon keeps her books in euros and wants to know which money the per-session spending cap on her firm's Claude agent is stated in.

She can read it from the `anthropic_beta_deployment` data source in the Anthropic Terraform provider (`anthropics/anthropic`, public beta). For a Claude Managed Agents deployment with a budget, `budget.limit.max_list_cost` is the maximum list cost a session may accrue, and its `currency` field is an uppercase ISO-4217 currency code. `USD` is the only currency currently supported, so the cap is not stated in euros. The accepted set is closed and grows only when a new currency is priced. The companion `amount` field is in minor units, which for USD means cents.

```hcl
output "cap_currency" {
  value = data.anthropic_beta_deployment.firm.budget.limit.max_list_cost.currency
}
```